To spend less per task on a Claude model, and often to finish sooner, a developer can have it do less thinking, tool calling, and self-verification. How much accuracy that costs varies with both the task and the model. The control for this is the effort parameter. A Messages API request that leaves it unset gets a model-specific default, which is `high` on Claude Sonnet 5.5 and Claude Fable 5.2 and `medium` on Claude Opus 5.5.